**A tau2-bench sweep from first check to final report**

This is the order of work that the eval-audit-and-sweep skill, part of Anthropic's "Picking the Right Model" workshop, lays out for sweeping Sierra's tau2-bench across models, thinking settings and effort levels. Each such combination is a cell, and a trial is an independent rerun.

**Before the sweep.** The agent code has been patched to pick up thinking and effort from environment variables. Claude runs 2-3 tasks with those knobs on and off to confirm the patch really takes effect, and the fastest evidence is the cost displayed in the terminal's `Agent Performance Metrics` panel.

**At launch.** Claude starts the runner through the Bash tool with `run_in_background: true`, which ties the notification to the sweep's real exit. Should `nohup ... &` be required instead, Claude checks `pgrep -f sweep_runner` before trusting a completion message.

**If the run is cut off.** The Bash tool's 10-minute timeout can interrupt the sweep, so the runner has to be resumable and is simply started again. It treats a cell as finished only when that cell's results file has the expected simulation count; complete cells are skipped, partial ones are redone, and finished work is not paid for twice.

**After each trial.** The runner writes `sweep_results_<trial>.json`.

**At the end.** A separate `plot.py` globs those files, averages them and produces `sweep_tokens.png`, `sweep_cost.png`, `sweep_latency.png` and `sweep_report.html`, following the encoding in section 3 of the skill's `sweep.md`. Claude points the user to the HTML report, a self-contained file with a data table and all three plots inlined as base64. The PNGs serve for embedding elsewhere.